Priya is building a panel beside the video in a web-based book club app, and each line should show who spoke, what they said, and when. She needs to know where the recognized words come from. In the Zoom Video SDK for Web, transcription text is delivered by the `caption-message` event on the `client`, and the Zoom plugin for Claude lists its payload:

```javascript
client.on('caption-message', (payload) => {
  const {
    msgId,       // Message ID
    text,        // Transcribed text
    userId,      // Speaker's user ID
    displayName, // Speaker's display name
    source,      // 'caption' or 'translation'
    language,    // Language code
    done,        // true = final, false = interim
    timestamp,   // Unix timestamp
  } = payload;
});
```

For her panel, `displayName` supplies the name, `text` the words and `timestamp` the time as a Unix timestamp. The `source` field lets her tell original captions from translated ones.